**`headersHelperArgs`**

`headersHelperArgs` is a string array in a `managedMcpServers` entry of Claude Desktop on 3P. It passes arguments to the `headersHelper` script, which prints the auth header, one per array item and in order. Left unset, the script runs with none. An argument cannot be empty or contain a double quote, a percent sign or a control character. Do not put secrets in arguments, because they are visible in the app log and to other processes on the device. The values below are examples.

```json
"headersHelper": "/usr/local/bin/search-headers",
"headersHelperArgs": ["--provider", "brave"]
```